# Decision guide: does this request need `anthropic-workspace-id`?

The `anthropic-workspace-id` header tells the Claude API which workspace a request uses. Whether to send it follows from the scope of the Developer API key, meaning whether the key was created for a single workspace or for the whole organization.

| Situation | What to do with the header |
| --- | --- |
| Key scoped to one workspace | Optional. If present, it must name that key's own workspace. |
| Key scoped to the organization, Claude API request | Required on each request. |
| Key scoped to the organization, Admin API request | Omit it, because the Admin API refuses it. |

Forgetting the header with an organization-scoped key produces a 400 `invalid_request_error` explaining that the key isn't scoped to a workspace. Either supply the header or switch to a workspace-scoped key.

When the header is needed, the Python SDK lets you choose how widely to apply it. Use `extra_headers` for a single call:

```python
client = Anthropic()
message = client.messages.create(
    model="claude-opus-5-6",
    max_tokens=1024,
    messages=[{"role": "user", "content": "Hello, Claude"}],
    extra_headers={"anthropic-workspace-id": "wrkspc_01AbCdEfGhJkLmNpQrStUvWx"},
)
```

Use `default_headers` when all of a client's requests go to the same workspace:

```python
workspace_client = Anthropic(
    default_headers={"anthropic-workspace-id": "wrkspc_01AbCdEfGhJkLmNpQrStUvWx"},
)
```